While mapping network paths for a ferry-timetable assistant, a developer notices that trace data about Claude calls can come from two places, and she wants to know which route each kind takes.

OpenTelemetry spans on Claude Platform travel differently depending on what produced them. Spans from a Claude SDK go directly from her environment to her exporter.

Spans emitted by the Claude API, one for each model request and each tool use that it runs, are sent by Anthropic. They go to a *destination* configured for her organization, which tells the API the observability platform's OTLP endpoint and how to authenticate with it. That endpoint has to be OTLP/HTTP, accept protobuf encoding, and sit at an HTTPS URL on port 443. An admin adds it in the Claude Console, and her code stays unchanged.